`inferenceBedrockBaseUrl` is a string key of Claude Desktop on 3P (third-party inference), available since version 1.2581.0 and labeled **Bedrock base URL** in the app. It points the app at a VPC endpoint or a gateway proxy for Amazon Bedrock. The value is `https://` and the host, plus any path that host needs; Amazon's Bedrock Mantle hosts need the `/anthropic` path. A `.mobileconfig` entry for a proxy looks like this:

```xml
<key>inferenceBedrockBaseUrl</key>
<string>https://bedrock-proxy.example.corp</string>
```